**Artifacts in a claude.ai import**

Artifacts come over as files when claude.ai history is imported into Claude Desktop on third-party (3P). For each artifact that Claude created in a conversation, and each file that Claude wrote with its file-creation tool, the import saves the final version as one of the imported conversation's output files. Earlier versions aren't kept. Past a size limit, the rest of a conversation's artifact content isn't imported, and the conversation says so.